**Q: Our helper script opens a browser for sign-in, and people often take more than a minute to finish. Can Claude Desktop on 3P wait longer?**

Raise `inferenceCredentialHelperTimeoutSec`, shown as "Credential helper timeout" and available since version 1.8089.0. In Claude Desktop on 3P (third-party mode), it sets how many seconds the app waits for the credential helper script, the executable in `inferenceCredentialHelper`, to finish. The default is 60, and it accepts integers from 1 to 600. Browser sign-in is the case that calls for a higher value. A bootstrap server's value applies only after user approval unless machine-scoped device management set that server's address (`trustBootstrapDelivery` overrides this default); MDM, local file and Enterprise Admin Console values need no approval.